The Claude Cookbook's orchestrator-workers recipe (Python, December 19, 2024), in which an orchestrator LLM delegates subtasks to worker LLMs, proposes four enhancements to its own implementation:

1. Execute workers in parallel using asyncio for better performance.
2. Implement retry logic for workers that fail.
3. Add a synthesis phase, where an LLM combines the worker outputs.
4. Experiment with orchestrator strategies, such as asking for more or fewer subtasks.

These are suggested next steps for the developer to build.